A nonprofit's developer tries out grant-proposal prompts in Claude Code, likes the results, and then ports them to a web app that calls the Messages API. Neither setup specifies an effort level, and he wonders whether the two start from different ones.

For Claude Opus 4.8 they start from the same one. As of the model's launch on May 28, 2026, the effort parameter, which sets the model's effort level, defaulted to `high` across all surfaces, including Claude Code and the Messages API. A request to `claude-opus-4-8` from the grant app that leaves the parameter unset therefore runs at `high`, matching the default in his Claude Code trials. He only needs to set the effort parameter himself if the app should run at some other level.